**Is it true that client updates from the legal-clinic `status` skill default to a 6th-grade reading level?**

Yes. In client mode, the `status` skill of Anthropic's legal-clinic plugin (anthropics/claude-for-legal) takes its reading level from the plain-language standards in the plugin's config file, `~/.claude/plugins/config/claude-for-legal/legal-clinic/CLAUDE.md`, and the default is 6th grade. The skill pictures the reader as a client who is probably stressed and possibly unfamiliar with legal process. Because the level comes from the config's standards, 6th grade is the default and the config is what governs.